One click on a number in the desk's Excel template takes an analyst to the exact line item it came from, highlighted in the original document. The numbers get into the template through a retrieval layer that draws figures from verified SEC filings and does the computation. Before that step, Claude has read the question against the whole indexed corpus and reconciled terminology that differs between companies and between time periods. The research platform that works this way is Kepler Finance, built by the startup Kepler.